Someone who wants to find hourly work from inside a Claude conversation, without leaving the chat, can use the Snagajob plugin. It appears in the Claude marketplace under the line "Find your next job," and an "Add to Claude" button on its page adds it. The address of that page is claude.com/marketplace/plugins/snagajob.